Hannah administers Slack for a publisher with two workspaces paired with Claude, one for editorial and one for sales. She has been adding the same calendar-tool access to one channel after another and is tired of repeating it.

Claude Tag has two broader places to apply access. Access added on a workspace's page, or a bundle (a group of access items) applied to the workspace, reaches every channel of that workspace. Access added on the **Slack** page, or a bundle applied there, reaches every channel of every paired workspace.

If only the editors need the tool, Hannah adds it on the editorial workspace's page. If both teams need it, she uses the **Slack** page. Anyone in a channel where a credential applies can ask Claude to act with it. One exception: credentials inherited from a workspace or the **Slack** page don't reach Slack Connect channels shared with another company.